# Briefing: IDC and Claude, October 2026

**The announcement.** Anthropic published an article on October 28, 2026 reporting two developments at IDC Research (IDC), which it called a global leader in technology intelligence for more than 60 years. IDC had worked with Anthropic to bring its IDC Quanta platform into Claude, with availability to IDC customers that same day. IDC had also rolled Claude out across its own company.

**The product.** IDC Quanta is an AI-powered technology intelligence platform. It opens IDC's proprietary forecasts, market data and research to customers. Inside Claude, it supports four kinds of work: benchmarking performance, sizing markets, choosing vendors and shaping strategy.

**The change in method.** Getting to a vendor shortlist or a competitive brief has traditionally required reading through long reports. The IDC Quanta MCP connector for Claude, the link that brings IDC's intelligence into Claude, changes the starting point. A customer describes the market, strategy or purchase at hand, and the connector returns finished analysis built on IDC's forecasts and data.

**The internal rollout.** Engineering adopted Claude before any other IDC team, according to the article. The engineers rebuilt the internal data repository that IDC's analysts use for research in three weeks, against an estimate of three months. The article also said that bugs in IDC's shipped code had come down significantly since the engineers began using Claude Code for testing.

**Access.** An IDC Quanta customer who uses Claude can add the connector from within Claude. Anyone else can contact IDC or book a demo.